An equipment-rental company runs services in several languages, and each needs Claude's multi-turn replies as typed booking records rather than raw text. All of them use the SDK helper for message threads, a Claude API beta (header `message-threads-2026-08-12`) that keeps a conversation on the server. The output format is given when the helper is created, and each SDK returns the parsed result its own way:

- C#: create the helper with `client.Beta.Messages.Thread<T>(...)`.
- Java: create it with `thread(...)` and `outputConfig(MyClass.class)`.
- Go: `Send` unmarshals into the struct that `Params.OutputConfig.Format.Schema` points to.
- PHP: `send()` sets `parsed` on the text blocks when `outputConfig` names a model class.
- Ruby: pass `output_config: {format: MyModel}` to `thread(...)`, then read `reply.parsed_output`.

Here `T`, `MyClass` and `MyModel` stand for the service's booking type.